Gareth, a freelance web developer, tends to tap Enter several times in a row. Once that habit sent a bug report from Claude Code before he meant to. He also wondered whether the list of sessions he pulls up is shown to Claude.

Claude Code 2.1.328 changed both commands involved. `/bug` now asks Yes or No before it sends anything, so a run of Enter presses no longer submits a report or opens GitHub.

`/list-agents` now displays its list only to the person who typed it. When Claude needs to know about sessions, it lists them itself. Gareth can check the list for his own reference and must confirm on purpose before a report goes out.